**Q: My tag push from a Claude Code cloud session was rejected. I take it the proxy is strict enough to stop Claude from pushing to `main` too?**

No, those are separate matters. The GitHub proxy, which handles all GitHub operations in Anthropic-hosted Claude Code cloud environments, rejects two kinds of push: deleting a branch, and pushing anything that isn't a branch. A tag falls in the second group, which explains your rejection.

The proxy places no limit on which branches a push can update, so it won't shield `main` or any other branch from an update. To control that, set up branch protection rules or rulesets on GitHub itself.